**Claude web search for shoppers**

Claude with web search, the internet-searching feature Anthropic announced on March 20, 2025, was described as a help to shoppers as well as to sales teams, financial analysts and researchers. Anthropic said shoppers can use it to compare product features, prices and reviews across multiple sources, with the goal of making more informed purchase decisions.